**`createBulletList` styles in the S&P Global tear-sheet skill**

`createBulletList(items, style)` is the docx-js helper that builds bullet lists in Word tear sheets generated by the S&P Global tear-sheet skill (anthropics/financial-services). It takes one of two styles. The skill assigns `"synthesis"` to earnings highlights, strategic fit, integration considerations and conversation starters, and it assigns `"informational"` to relationship entries.

```javascript
// items: string[], style: "synthesis" | "informational"
createBulletList(items, "synthesis");      // earnings highlights, strategic fit,
                                           // integration considerations, conversation starters
createBulletList(items, "informational");  // relationship entries
```